**Seven tools with the `snomed_` prefix**

Seven tool names starting with `snomed_` are available to Claude for working with the SNOMED CT clinical terminology. Three refer to the hierarchy: `snomed_get_ancestors`, `snomed_get_children` and `snomed_get_descendants`. The other four are `snomed_lookup`, `snomed_validate_code`, `snomed_subsumes` and `snomed_expand`. Together they form part of the tool list of SNOMED International's connector on the Claude marketplace, SNOMED CT Terminology.